**I saved the file ID from my upload so I can detach the file later. That's the ID the detach call wants, isn't it? Ruby, Claude Managed Agents.**

Save a different one. Attaching a file to an open session creates a resource, and the resource gets an ID of its own, in the form `"sesrsc_01ABC..."`. It comes back from `client.beta.sessions.resources.add`:

```ruby
resource = client.beta.sessions.resources.add(
  session.id,
  type: "file",
  file_id: file.id
)
puts resource.id # "sesrsc_01ABC..."

client.beta.sessions.resources.delete(resource.id, session_id: session.id)
```

So `file.id` goes in when you attach, and `resource.id` goes in when you detach. The beta `delete` method also needs to know the session, which you supply as `session_id: session.id`. If you didn't keep the resource ID, `client.beta.sessions.resources.list(session.id)` shows the session's resources again.